**Tight budget here. What are the options for sharpening a noisy Claude eval, cheapest first?**

When the noise floor (the ± uncertainty on the difference between two variants) is too large for your decision, there are four levers, in order of cost:

1. **More reps**, meaning more repeat runs per case. This is the cheapest, and paired designs, which compare variants on the same cases, make the reps go further.
2. **More cases.**
3. **A pairwise or continuous metric** in place of a binary pass/fail one.
4. **Trimming to discriminating cases** (those that separate the variants) while you iterate, followed by a confirmation run on the full set at the end.

If you choose the fourth, the full-set confirmation is part of the lever, so budget for it.